**Storage setup around attaching a customer-managed key**

*Q: Do I need to configure storage before or after attaching a CMEK on Claude Platform?*

That depends on which storage the workspace uses. With customer-owned storage, meaning your own bucket, storage comes first: connect a storage destination to your organization under **Storage destinations**, then attach the customer-managed key (CMEK). If the workspace uses Enterprise Frontier Safeguards (in beta), follow that feature's setup steps for Claude Platform.

With Anthropic-managed storage, there is no follow-up work. You select the key under **Encryption key** on the Claude Console's Data retention page, save, and you're finished with that workspace.